**Letting Claude run read-only BigQuery queries on chosen datasets**

Running a read-only BigQuery query from Claude Tag takes two permissions on Claude's service account: one to run query jobs and one to read the data. Running jobs comes from BigQuery Job User (`roles/bigquery.jobUser`), granted at the project level. Reading comes from BigQuery Data Viewer (`roles/bigquery.dataViewer`), which belongs on each individual dataset; keeping it off the project is what limits Claude to the datasets the admin picked. This pair of grants is the role setup for the Claude Tag BigQuery connector.